**Four mistaken beliefs about analyzing Claude API costs**

**"Nothing can be done until the app logs usage."** An application that does not yet record `response.usage` per request can still be analyzed. The work proceeds on an estimate drawn from the request-building code. Adding the logging is noted as its own free-win change, a free win being a change that leaves output quality untouched.

**"Cache hit rate is just average gap versus TTL."** TTL (time to live) is the lifetime of a prompt-cache entry. Setting it against the mean time between requests overlooks burstiness, the way real traffic clusters. Two better methods exist for applications without usage data, and the choice depends on what was recorded. Request timestamps allow a simulated TTL walk over the real sequence of arrivals. Aggregate volume alone allows an approximation that assumes Poisson arrivals.

**"A monthly bill total justifies a dollar promise."** When the evidence is a bill total reported by the user, or app-side `usage` logs, a savings ceiling is stated as a percentage of the current bill. Dollars are confined to a parenthetical of the form "(~ $Y at your reported $X/mo)". A line reading "10% (~ $300 at your reported $3,000/mo)" asserts the 10%, while the $300 is the user's own arithmetic.

**"If it works on the Claude API, it works everywhere Claude runs."** A cost lever available first-party may be missing on Bedrock, Vertex, Foundry, Claude Platform on AWS, or Claude Models on Google Cloud (Anthropic managed). Availability is checked before any sizing happens. A lever the target platform does not support is left out of the ranking and listed under "skipped" with the reason it is unavailable.